**Is there a fast mode in Claude Tag? I use /fast in Claude Code all the time and want the same thing in Slack.**

Yes. Claude Tag's counterpart to Claude Code's `/fast` command is a message you post in the Slack thread:

```text
@Claude !fast
```

This turns on fast mode for that one thread, so a different thread needs its own `@Claude !fast`. There is a prerequisite: an Owner has to allow fast mode first, and the command works only after that. Having `/fast` turned on in your terminal makes no difference to Claude Tag, since its sessions run in a sandbox that doesn't load settings from your machine.